**Q: My plan for Claude Opus 5.6 is to set a tiny `budget_tokens`, since `disabled` was refused. Sound?**

It will be refused too. Claude Opus 5.5 rejects `thinking: {type: "disabled"}` and `thinking: {type: "enabled", budget_tokens: N}` at every effort level, and Claude Opus 5.6 and Claude Sonnet 5.6 do the same, on Amazon Bedrock as well. The 400 for the first form begins `"thinking.type.disabled" is not supported for this model.`, and the budget form names `"thinking.type.enabled"` instead. On these three models, drop the `thinking` param and lower `output_config.effort`:

```json
{
  "model": "claude-opus-5-6",
  "output_config": {"effort": "low"}
}
```